The practice profile template in the cold-start-interview skill of Anthropic's commercial-legal plugin (claude-for-legal repository) defines the layout of the document that describes a contracts team. Its headings, in order, are:

1. Who we are
2. Who's using this
3. Available integrations
4. Playbook
5. Escalation
6. House style
7. Outputs
8. Seed documents reviewed
9. Review preferences
10. NDA triage preferences
11. Playbook monitor settings

"Who we are" includes a field labeled "The thing that hurts," which is to be written in the user's own words.